A stargazing app built on Claude tells users which planets are visible tonight. On Thursday someone disabled its star-chart lookup tool in the test setup while debugging, and Friday's prompt change now scores well below the original run. The prompt may be innocent.

Eval hill-climbing catches such cases with an environment fingerprint recorded alongside the baseline, the run of the unmodified app. The fingerprint covers the repo commit, lockfile hash, local patches or stubs, disabled tools and model id. It is re-verified before each round's run, not just once. A changed fingerprint means a new baseline must be taken, because the comparison with the old one is broken whether the new score looks better or worse. Here the check would have flagged the disabled tool before Friday's run was launched.